What a person can see and do with isolved HR data inside Claude depends on that person's role and on the organization's setup. Access is limited to data the role is authorized to see, and the available capabilities change with the organization's isolved configuration and enabled services. Authentication is handled via OAuth. These conditions are stated in the Claude marketplace listing for the isolved People Cloud connector.